Prompt caching changes how a Claude API response reports input in its `usage` field. The input count is divided among three fields, and each of them counts toward the context window, the text that the model can reference while responding. The input's share of the window is therefore the sum of all three:

```text
input_tokens + cache_read_input_tokens + cache_creation_input_tokens
```

Reading `input_tokens` alone leaves out whatever the other two fields report.